**Q: I assumed validation loops in Agent Skills require a script. My skill edits prose against a style guide, so there's nothing to execute. Am I out of luck?**

No script is required. A validation loop in an Agent Skill has the agent do the work, run a validator, fix issues and repeat until validation passes, and a reference document can play the part of the validator. Instruct the agent to check its work against the reference before finalizing. For your skill, the style guide is that reference: the agent makes its edits, compares them with the guide, corrects whatever doesn't match, and checks again. A script is only one of the options, alongside a reference checklist or a self-check.